**The google-merchant-center-products skill**

google-merchant-center-products is the skill in the Google Merchant Center by Markifact plugin for Claude that adds, updates and removes Google Merchant Center products through Markifact. It is used for product data such as titles, prices, availability and identifiers, and also for regional and local inventory. The plugin's listing says that every change waits for the user's approval.